**Pointing Claude Desktop at an enterprise GitHub address**

Organizations on github.com supply no address when they configure the local GitHub connector in Claude Desktop on third-party inference. Those on GitHub Enterprise Server or on an Enterprise Cloud tenant at `ghe.com` give the base URL instead, and only HTTPS is accepted. If that URL has a port, the entry must also contain `clientId`, the client ID of a registered app. The address belongs in the optional `host` field of the `managedMcpServers` entry:

```json
{"name": "GitHub", "server": "github", "clientId": "OAUTH_APP_CLIENT_ID", "host": "https://<tenant>.ghe.com"}
```